GKE 1.35 is the cluster version required for rolling self-hosted Claude Managed Agents back to 0.16.x or earlier when sandboxes run on Google Kubernetes Engine (GKE). Return to those releases only if the cluster is still on that version. The condition is the same for both rollback methods, redeploying the old release and restoring a database backup.